**Where Claude Cowork finds local files and saves its output**

Suppose you hold `acme-pricing-page.pdf`, `acme-datasheet.pdf`, `positioning-v7.docx` and `comparison-Q1.pptx` and want Claude to compare your product with Acme's. Gather all four in one location on your computer, for example `Competitive / Acme`, and grant Claude access to it through the Claude desktop app. The finished sales deck and Excel matrix will appear beside those source files, because Claude writes its results back there. In Claude Cowork, this location is called the working folder.